DeepsearchQA is a web search benchmark that gives agents research queries with many correct answers, all of which must be found through web search. It tests whether an agent can systematically plan and execute multi-step searches without missing any answers. Results are reported as an F1 score, a measure that balances precision and recall, so it captures both the accuracy of the returned answers and the completeness of the search. Anthropic used DeepsearchQA in its February 2026 evaluation of dynamic filtering.